**We're on Claude Enterprise. Can our helpdesk lead contact Anthropic's human support without us making her an Owner?**

Yes. On Enterprise plans, a Primary Owner or Owner can designate support contacts, which are members allowed to reach human support without holding an Owner role. Once your helpdesk lead is a designated support contact, she'll see an option to wait for a human while chatting with Fin, Anthropic's AI support bot. By default, Admins and Owners keep their human support access.

Other Enterprise members have their conversations handled by Fin. When one of them needs escalation, the Primary Owner, an Owner or a designated support contact reaches out on that member's behalf.